**Auto mode behind a proxy or on a cloud platform**

Pointing `ANTHROPIC_BASE_URL` at an LLM gateway or proxy doesn't stop Claude Code from asking the server to check auto mode actions: from v2.1.278 it makes that request by default, regardless of plan. Sessions on Microsoft Foundry, Google Cloud's Agent Platform, Amazon Bedrock, and Claude Platform on AWS follow the same default and version floor. For a signed-in Claude apps gateway session, the request starts at v2.1.280. In each case the feature being requested is server-side classifier review, which replaces Claude Code's own classifier requests.